Requiring a per-session opt-in for Claude Code's fast mode (speed at a higher per-token cost) is reversible. While the requirement is active, a person's saved `fastMode: true` stays in their user settings, where it no longer enables fast mode at session start. Once the requirement is lifted, that saved value works again, and fresh sessions on supported models open with fast mode on; Fable 5.2 also needs `/fast` to have been run while using it. The key that switches this requirement on and off is `fastModePerSessionOptIn`.